Reviewing a plan to connect a Claude agent to a private route-planning MCP server, the lead engineer at a bike-courier service asks two things. If certificates are created automatically, where does the private key end up, and who handles expiry?

For MCP tunnels on Claude Platform (research preview, access by request) with programmatic access, the tunnel stack running in your network does the work. It fetches the tunnel token through the Tunnels API, generates the CA (certificate authority) and server certificate locally, and registers only the CA's public certificate with Anthropic. The private key never leaves your environment.

Two duties remain with the team. They're responsible for securing the private keys, and for renewing the server certificate before it expires. The lead assigns an owner for key storage and puts the server certificate's expiry date on the operations calendar.